**How do I pass a secret to an Anthropic Terraform resource, and how do I rotate it afterwards?**

Use a write-only argument. In the beta `anthropics/anthropic` provider, these are the arguments whose names end in `_wo`, and they need Terraform 1.11 or later. Supply the value from a variable declared as ephemeral:

```hcl
variable "secret_value" {
  type      = string
  ephemeral = true
}
```

Assign `var.secret_value` to the resource's `_wo` argument, and set the matching `_wo_version` argument alongside it. That version is what controls rotation: to send a new secret, supply the new value and change `_wo_version`, then apply. The exact argument names depend on the resource, so look them up on its Terraform Registry page.